One tool missing from what Claude receives for an MCP App's view can be the result of how the tool was named. A space or slash is outside the permitted set of letters, digits, periods (`.`), underscores (`_`), and hyphens (`-`). More than 128 characters is too long, and a duplicate within the same view is also disallowed. In each case the tool never reaches Claude. Readable wording such as "Add item" belongs in the app tool's `title`, and the restricted field is its `name`.